**Troubleshooting: Managed Agents web tools return errors or missing results**

These entries cover `web_search` and `web_fetch` from `agent_toolset_20260401` in Claude Managed Agents sessions.

**A fetch fails and mentions `url_not_allowed`.** The `agent.tool_result` event has `is_error: true` and its content names `url_not_allowed`. This is the result the agent gets when the URL falls outside the domain list on the `web_fetch` entry, meaning its `allowed_domains` or `blocked_domains`. Compare the host with that list.

**Search results look thin, with no error.** `web_search` filters silently. Results outside its domain list are dropped without notice, so check the list on the `web_search` entry.

**Neither tool returns anything under `limited` networking.** Inspect the environment's `allowed_hosts`. In a limited environment it applies to the web tools: fetches to unmatched hosts produce an error result, and search omits those hosts. With no hosts listed, you get neither pages nor search results.

**Every call to one tool errors, but the session keeps going.** An admin may have turned the tool off for the organization. The web search and web fetch settings on the Claude Console's Capabilities page, `https://platform.claude.com/settings/capabilities`, apply inside sessions. Calls to a disabled tool return an error result to the agent, and the session continues.

**A permitted URL still fails.** Two causes are worth checking when the organization has domain restrictions. The organization's list may exclude the URL even though the tool's list permits it. The URL may also redirect: `web_fetch` returns an error result when either list excludes the original URL or any URL that a redirect leads to. Search follows the same two-list logic and returns only results that both lists allow.